A customer support vice president is drafting the charter for an AI trial. Under "Goal" he has typed a single word, "transformation," and the launch is two weeks away.

Anthropic's Claude Cowork deployment guide uses that very word as its example of what falls short. It advises defining success among the relevant stakeholders before the pilot starts, and it draws the contrast this way: "Hours saved per week" is measurable, and "Transformation" is not.

The timing and the measurability both matter because Anthropic suggests that teams start with a pilot, evaluate the results, and scale from there. To follow the advice, the vice president would gather the stakeholders of his Claude Cowork pilot before launch, agree with them on a measure such as hours saved per week, and write that into the charter in place of his one-word goal.